The gateway at Aisha's logistics firm rejects pre-release beta values, so everyone runs Claude Code with `CLAUDE_CODE_DISABLE_EXPERIMENTAL_BETAS=1`. While testing auto mode, she sees the **Auto mode server** row in `/status` read `Disabled` from the start of the session. Removing the variable isn't an option for her gateway.

She doesn't have to remove it. When a gateway set with `ANTHROPIC_BASE_URL` needs that variable, it stays, and `CLAUDE_CODE_AUTO_MODE_SERVER=1` goes in the shell or user settings so that Claude Code sends auto mode's server-side checks:

```bash
export CLAUDE_CODE_DISABLE_EXPERIMENTAL_BETAS=1
export CLAUDE_CODE_AUTO_MODE_SERVER=1
```

The location matters when an administrator controls the configuration. If managed settings set `CLAUDE_CODE_DISABLE_EXPERIMENTAL_BETAS`, then `CLAUDE_CODE_AUTO_MODE_SERVER=1` must be set in managed settings too. Aisha restarts Claude Code afterward and reads the row again.